Most requests to a publisher's manuscript-review tool are short questions, while some send an entire novel to the Claude API. The developer derived one price per token for the model from the organization's reports and is about to use it to forecast next quarter's spend.

Some Claude models have prices that change with prompt length, which Anthropic's Pricing page describes as long context pricing. For any such model, a rate obtained by dividing `GET /v1/organizations/analytics/cost` amounts (cents) by `GET /v1/organizations/analytics/usage` token counts must be checked against the Pricing page before it is used.

The developer first confirms on that page whether the tool's model has long context pricing. Both Usage and Cost Analytics API reads should be grouped by `model` and `service_tier`, plus `context_window` where prices differ by it. The derived figure is then compared with the published rates, and it enters the forecast only after that comparison.